**The workload identity provider refused Claude's token**

*Q: I've set up workload identity federation plenty of times, but my Google provider is rejecting the token from Claude Tag's Google Cloud identity connection. Where do I start?*

Start with the provider's attribute condition, the rule that decides which tokens the pool accepts. A token refused by your provider usually means that condition didn't accept it. Work through these checks in order:

1. The organization ID in the condition. Compare it with the **Tenant ID for tokens** row in the **Connect a Google Cloud identity** dialog under **Cloud roles**.
2. The issuer URL, which should be `https://identity.anthropic.com/agents`.
3. The allowed audience. The token's audience is the value entered in the connection's **Workload identity provider** field.

A permission error on the API call itself has different causes, namely role grants or a VPC Service Controls perimeter.